**Got a prompt I can paste for a vendor risk review?**

This one is suggested for Claude Cowork:

```
Score this vendor's SOC 2, security questionnaire, DPA, and MSA against our risk framework. Write the review memo with a clear go or no-go and the required mitigations with owners. Cite the source document and section for every finding.
```

Before sending it, put those four vendor documents and your risk framework in one folder and give Claude access to it in the Claude desktop app. DPA stands for data processing agreement and MSA for master services agreement. Claude writes the scored memo and mitigation list back to that folder. The prompt works whether or not you have the Operations plugin.